On a split domain, meaning one routed through several identity providers, what happens after a user types an email address depends on how many providers that user is offered. With just one, sign-in proceeds directly to it. With two or more, each gets a button bearing its name on claude.ai, platform.claude.com, and admin.claude.com, and likewise in Claude Desktop and Claude Mobile. This applies to the beta for centrally managed parent organizations on Enterprise plans and Claude Platform. The screen with the buttons reads "Choose your identity provider".